`Authenticate` is the choice in Claude Code's `/mcp` panel that starts the browser sign-in for an MCP (Model Context Protocol) server protected by OAuth. It's also how you retry after a failed sign-in. Inside a session, run:

```text
/mcp
```

Select the server from the list and choose `Authenticate` again. If no browser opens automatically, copy the URL shown in the terminal and open it manually.